**Q: We rely on App Attest today and are planning a move to Enterprise Frontier Safeguards for the same workspace. Anything to worry about?**

Yes: App Attest won't work there after the move. On Claude Platform, App Attest doesn't work in a workspace with Anthropic Human Review off, and a workspace that uses Enterprise Frontier Safeguards always has it off.

Anthropic Human Review is the process that lets a small team at Anthropic review what automated safety monitoring finds. The same limit applies if you stay on Anthropic-managed storage and turn the review off with Enterprise Data Controls (beta). The traffic that depends on App Attest needs a workspace where Anthropic Human Review is still on.